**Q: I'm listing models with Anthropic's Terraform provider and a model I know was retired isn't showing up. I'm guessing retired ones are hidden unless I ask for them?**

Your guess is correct. The `anthropic_models` data source in the Anthropic Terraform provider has an optional `model_lifecycle` argument, a List of String with up to 3 values, that keeps models in any of the stages you name: `active`, `deprecated` or `retired`. With the argument omitted, you get `active` and `deprecated` models only. Retired models are returned only when `retired` is requested explicitly.

```hcl
data "anthropic_models" "all_stages" {
  model_lifecycle = ["active", "deprecated", "retired"]
}
```

An empty list is not the same as omitting the argument. An empty list matches nothing.